**`getUser` in the Zoom plugin's user-and-meeting example**

`getUser` is a small helper in the "User and Meeting Creation Chain" example of the Zoom plugin, part of Anthropic's knowledge-work-plugins repository. It reads a Zoom user's details, `status` among them, by sending `GET https://api.zoom.us/v2/users/{userId}` with an `Authorization: Bearer <accessToken>` header. The helper uses the `axios` HTTP client and returns the response body:

```javascript
async function getUser(userId, accessToken) {
  const response = await axios.get(
    `https://api.zoom.us/v2/users/${userId}`,
    {
      headers: { 'Authorization': `Bearer ${accessToken}` }
    }
  );
  return response.data;
}
```